A fleet-telemetry company prototyped its diagnostics agent in Python, built a dashboard in TypeScript, and is now porting the backend to Go. The Go developer searches for a `create` method on agents and finds nothing by that name.

All Claude Managed Agents SDK resources live under the beta namespace. Python and TypeScript reach them as `client.beta.*` and share identical method names. Go uses `client.Beta.*`, where `create` becomes `New` and `retrieve` becomes `Get`:

| Python / TypeScript | Go |
| --- | --- |
| `client.beta.agents.create` | `client.Beta.Agents.New` |
| `client.beta.agents.retrieve` | `client.Beta.Agents.Get` |
| `client.beta.agents.update` | `client.Beta.Agents.Update` |
| `client.beta.agents.list` | `client.Beta.Agents.List` |

The same renaming applies to environments, sessions, vaults, credentials, memory stores and memories, so `client.beta.sessions.create` ports to `client.Beta.Sessions.New`, and `client.beta.vaults.retrieve` ports to `client.Beta.Vaults.Get`.